A solo practitioner has just added an AI plugin for advisors and is looking at it for the first time. Nothing is linked to her software yet, and she does not know where to begin.

Claude for Financial Advisors, the plugin for Claude Cowork, has a skill for this first session, called `onboarding`. It welcomes and sets up a new user. The skill gets to know the advisor's firm, learns her day-to-day pain points and her tech stack (the collection of software the practice runs on), and walks her through connecting those tools. The connection step matters because the plugin's workflows draw live data from a firm's existing tools through third-party connectors, and the plugin itself holds no client data.